Rulebook translations at a board game publisher stopped overnight. Someone had changed the model name in the job's configuration while leaving every other setting alone, and the log now shows a 400 response from the Claude API:

```text
"thinking.type.between_tools" is not supported for this model.
```

The job had been built for Claude Sonnet 5.5, the only model that accepts the `"between_tools"` thinking type as its way to turn thinking off. The message means that this type reached some other model. The repair is to send a thinking type that the new model accepts.

When the new model is Claude Sonnet 5.6, the message is longer. It continues with the advice given for models that always think: use `"thinking.type.adaptive"`, and set `"output_config.effort"` to `"low"` to minimize thinking.